`error.details.error_code` is absent from two errors of the Admin API's External Storage activate request, which activates a customer-owned bucket for Enterprise Frontier Safeguards (beta). A 400 without it means Anthropic refused your bucket's details: the AWS account ID, bucket name, or region on Amazon S3, or the region, project number, or bucket name on Google Cloud Storage. Its `message` says what to do. A 503 without it means Anthropic couldn't run its check, so try again in a few minutes and tell your Anthropic account team if it keeps happening. On Amazon S3, the attach request can return that 503 too.